**Patching `storedVersions` on a CRD is just bookkeeping, right? Our GKE cluster upgraded before we finished the `v1beta1` move, and I'd like to patch it now.**

It is riskier than bookkeeping. On a self-hosted Claude Managed Agents cluster that reached GKE 1.37.2-gke.1325000 before the Agent Sandbox move to `v1beta1` was complete, setting `status.storedVersions` to `["v1beta1"]` could leave every object of a resource type unreadable.

Whether you can go ahead depends on step 4 of the move, the loop that patches each sandbox, claim, template, and warm pool so it is stored as `v1beta1`. If that loop patched every object while the cluster ran 1.36.3-gke.1767000 or a later 1.36 version, you can proceed. In any other case, ask Google Cloud support before you patch.